**`BetaOutputConfig` on a regular `client.messages()` call?**

*Everything in my Java app goes through `client.messages()`. Can I just drop a Claude task budget into those requests?*

No, task budgets live on the beta endpoint. In the Anthropic Java SDK you send them through `client.beta().messages()`, with the `MessageCreateParams` from `com.anthropic.models.beta.messages`. A class of the same name exists in `com.anthropic.models.messages`, so check the import. The budget is a `BetaTokenTaskBudget`, set inside the output config:

```java
.outputConfig(BetaOutputConfig.builder()
    .taskBudget(BetaTokenTaskBudget.builder()...))
```

The `...` stands for the remaining builder calls. Two other features follow the same pattern of a beta endpoint and `Beta`-prefixed types: context editing, configured with `BetaContextManagementConfig`, and the MCP connector, which uses `BetaMcpToolset`. If you plan to adopt either, those requests move to the beta client as well.